Halfway through a debugging session, Marisol remembers that she discussed the same database error with her coding assistant yesterday. She wants to jump back to that earlier exchange without leaving the program, and afterwards pass it along to a teammate.

Claude Code, Anthropic's agentic coding tool for the terminal, has a slash command for each step; slash commands are typed at the prompt and begin with `/`. Version 1.0.27 added the one that switches conversations within Claude Code:

```
/resume
```

Version 1.0.44 added the one that quickly exports a conversation for sharing:

```
/export
```

Marisol types `/resume` to move to yesterday's conversation, then `/export` to produce something she can share. On a build from 1.0.27 up to just before 1.0.44, she would have had the first command but not the second.